Did the shell command that Claude ran in the code execution sandbox succeed? On the Claude API, a `return_code` of 0 says yes and a non-zero value says no. A successful listing such as `ls -la | head -5` comes back in this shape (output shortened):

```json
{
  "type": "bash_code_execution_result",
  "stdout": "total 24\n...",
  "stderr": "",
  "return_code": 0,
  "content": []
}
```

Printed output appears in `stdout` and error messages in `stderr`. The empty `content` list means that no files were captured. This object, the result of a `bash_code_execution` call, is typed `bash_code_execution_result`.